Image inputs, tool definitions and caching all carry over when Claude Messages API requests are grouped for asynchronous processing, as most features do. A few settings have to be removed first: `fallbacks`, `speed`, `stream` and `max_tokens: 0` are not allowed. The same goes for async tools, so a request that relies on the wait tool, or that puts `status` on a `tool_result`, doesn't qualify. These are the restrictions of the Message Batches API.